Linking an AWS account to an Anthropic organization is a step that an Enterprise Frontier Safeguards (EFS) platform applicant on Amazon Bedrock cannot reverse itself. The organization to sign in to is the one that will hold the user profiles representing end customers. Once signed in, the applicant links the account, submits its request to be a platform, and accepts the EFS terms for customer use. All of this happens in Anthropic's Verification Portal.